**Q: Am I correct that `server_tool_results` in the `anthropic_beta_agent` data source is only about web search hits?**

Not quite, because it covers two tools. In the Anthropic Terraform provider (public beta), `anthropic_beta_agent` retrieves a Managed Agents agent, and `tools.agent_toolset_20260401.configs.web_fetch.url_sources.server_tool_results` says which of the web_search and web_fetch tools' results contribute URLs that may be fetched. The results of web_fetch itself are therefore in scope alongside those of web_search.

The attribute is read-only and is null when not set, which allows both tools' results. Custom tools are handled elsewhere: their results fall under the sibling attribute `client_tool_results`, while URLs in the text of user messages fall under `user_input`.